**`TypeError` from `AgentDefinition(max_turns=5)`. Isn't Python all snake_case?**

Q: `ClaudeAgentOptions` happily takes `permission_mode`, so I wrote my subagent's fields in the same style, and construction fails.

A: The two classes use different naming styles. In the Python Agent SDK (`claude-agent-sdk`), `AgentDefinition` has camelCase field names such as `disallowedTools`, `permissionMode` and `maxTurns`, because they map straight onto the wire format shared with the TypeScript SDK. `ClaudeAgentOptions` spells its equivalent top-level fields in snake_case, as in `disallowed_tools` and `permission_mode`.

Since `AgentDefinition` is a dataclass, a snake_case keyword raises `TypeError` as soon as you construct it. Rename the keyword:

```python
from claude_agent_sdk import AgentDefinition

agent = AgentDefinition(
    description="Reviews code changes",
    prompt="You are a code reviewer.",
    maxTurns=5,
)
```